Each time his architecture studio wins a project, Oluwaseun sets up a common area in Zoom chat for it, and when a lead architect moves on he hands that area to someone else. He wants the studio's project system to do this through the API.

These areas are Zoom Team Chat shared spaces. The granular OAuth scopes reference in the Zoom plugin for Claude, in Anthropic's knowledge-work-plugins repository, maps each action to a scope, the permission string an OAuth app uses:

| Action | Scope |
|---|---|
| Create | `team_chat:write:shared_space` |
| Get | `team_chat:read:shared_space` |
| Update settings | `team_chat:update:shared_space` |
| Delete | `team_chat:delete:shared_space` |
| List | `team_chat:read:list_shared_spaces` |
| Transfer ownership | `team_chat:update:shared_space_owner` |

All six are also listed with an `:admin` suffix, as in `team_chat:write:shared_space:admin`. The handover has its own scope, separate from the one for updating settings.